After a customer has approved a connection and the app has exchanged its code at `https://auth.claude.com/v1/oauth/token`, where do the billable calls go? In the Claude Platform OAuth beta, they leave the authentication host behind. Requests that bill a customer, and also requests about user profiles, are Claude API requests. Their destination is the Claude API host, `https://api.anthropic.com`.